**Q: Updating a Claude Tag Bundle credential with several fields at once. If one is invalid, do the others still save?**

They don't. The Claude API's beta Update Bundle Credential endpoint is all-or-nothing: if any field is refused, no field is stored. A request with an acceptable `display_name` and a refused `allowed_hosts` list leaves both values as they were.

The body takes four parameters, all optional: `allowed_hosts`, `auth`, `display_name` and `path_prefixes`. Any field you leave out stays unchanged, so you can send only what you want to alter. This body changes the name and nothing else:

```json
{
  "display_name": "Internal billing API"
}
```